**Q: Desktop app, SSH session, error card says it couldn't create a worktree on my server. What now?**

Start with the card itself. In the Claude Code Desktop app, an SSH session can show `Couldn’t create a worktree on <host>`, where `<host>` is the remote machine you connected to. That headline doesn't tell you why the worktree creation failed, so check the card's details, which is where you find the cause.

Once you've read the cause, retry in one of two ways: select **Try again**, or send a message in the session. The order is details first and retry second, so you know what went wrong on the host before you make another attempt.